**Q: Blank deck, no slides yet. Can Claude start it for me?**

Yes. Claude for PowerPoint, which also goes by the name Claude in PowerPoint, can create a new deck from a prompt. A prompt here is simply your description of what you need. For example, you might ask for a presentation that summarizes a project's progress for your team, and Claude generates the slides from that description, matching your brand guidelines. You do this without leaving the PowerPoint app. Creating a deck from a prompt is one of the basics of Claude for PowerPoint, together with editing slide content and keeping the presentation on-brand from the start.